**How to search Gmail for complaints with the review-reputation skill**

Anthropic's Small Business plugin, in the anthropics/knowledge-work-plugins repository on GitHub, includes a skill named review-reputation. Among its instructions for Claude is guidance on finding customer complaints in a business owner's Gmail. These steps follow that guidance.

1. **Avoid the short list.** The skill's gotchas file gives this as its example of a bad search when it is the only one run:

   ```
   refund cancel unhappy
   ```

2. **Account for how customers write.** The file warns that people do not describe a bad experience in standard complaint keywords. A customer whose experience would rate one star often writes "took forever" or "never again" rather than "disappointed." Neither phrase contains any of the three words in the short list, so that search would not match on them.

3. **Use the full seed list.** A seed list is the set of starting terms for the search. The skill keeps its list in the file `sources.md`, and it tells Claude to use all of it. The list includes everyday phrasings like "took forever" and "never again."

4. **Leave the filtering to theme extraction.** Theme extraction is the step that sorts feedback into recurring topics, such as slow shipping. A broad search returns some messages that are not complaints, and the skill assigns the job of telling signal from noise to that step instead of to the keyword list.

The trade-off behind the last two steps is stated in the gotchas file: "over-inclusion is cheaper than a missed theme." An irrelevant email can be filtered out afterward, while a complaint that the search never retrieved cannot contribute to a theme.